**Q: Checking my understanding of claude-for-legal: something like risk appetite is stored once for all the plugins, but house style is kept separately by each plugin. Correct?**

A: Correct, going by the law-student plugin's cold-start-interview skill. It lists nine items that belong in the shared company profile, `~/.claude/plugins/config/claude-for-legal/company-profile.md`: practice setting, company name, industry, what-you-sell, size, jurisdictions, regulators, risk appetite and escalation names. These should not be asked again once that profile exists. Plugin-specific questions stay per-plugin, and the skill's examples of those are playbook positions, review framework, house style and supervision model.